**Q: Using Claude Mythos Preview. I figured web fetch follows the same platform list as for other models. Right?**

The list for that model is shorter. For Claude Mythos Preview (`claude-mythos-preview`), the web fetch tool, which retrieves webpages and PDFs into Claude's context, is available on the Claude API and Microsoft Foundry. The general list for web fetch also names Claude Platform on AWS and Claude Models on Google Cloud (Anthropic managed), so don't assume those two apply to Mythos Preview.

If you choose Foundry, note the hosting rule for web fetch there: deployments hosted on Azure support only the basic `web_fetch_20250910`, while deployments hosted on Anthropic support all versions.